Knowing whether a solo lawyer's cases last weeks, months or years helps the other skills in Anthropic's litigation-legal plugin (claude-for-legal repository) scale their effort and deadline horizons. The plugin asks for that typical duration at setup, along with how many active matters the lawyer carries, the split between plaintiff and defense work and across practice areas, the states and courts of practice (federal included if relevant), and the signs of being over capacity. These questions are Section S1, "Practice shape and caseload", of the solo path in the `/cold-start-interview` skill.